**Our ops lead worries that adding a diagnostic beta header to live Claude traffic will alter the answers users get. Will it?**

Not this one. Sent alone, `thinking-binding-controls-2026-08-01` adds an `input_transformations` array to each Claude API response and leaves the model's input as it was.

That makes it suitable for monitoring. On Claude Fable 5.1, Claude Opus 5.5, Claude Sonnet 5.5 and Claude Haiku 5.5, a request can fail the prefix check (because `system`, `tools`, or an earlier message changed after a thinking block was produced) without any error, and the failing thinking then reaches the model. To find those cases, send the header, leave `thinking.block_binding.prefix_mismatch_behavior` unset, and log the array from every response. Each block that got through appears as a `thinking_mismatch_allowed` entry.